At a landscaping firm, the office manager discovers that five crew leads each messaged Claude separately this month to ask how to lay out a weekly job schedule. Five people received five answers, and none of them knew the others had asked.

In Claude Tag, where Claude takes part in the workspace as a teammate would, the place a question is asked decides who else it helps. An answer given in a DM stays with the person who asked. An answer given in a public channel can be read by colleagues, who then have no need to ask again.

The fix is to move such questions to the public channel where scheduling is discussed. One crew lead asks there, and the other four can read the thread. Direct messages still fit questions that concern only the person asking.